**Q: Can the input box in Claude Code agent view suggest my git worktrees? Also, do I lose my text if I type a command that agent view doesn't support?**

Both points changed in Claude Code v2.1.203. The box is the dispatch input, where you describe a task for a new background session. Typing `@` there began also listing the registered git worktrees of the launch repository, limited to those that live inside its directory tree.

As for unsupported commands, a command that isn't available in agent view began leaving the typed text in the input, so you can edit what you wrote. Agent view opens with `claude agents` and is in research preview.